**The transcript line that starts with a mod's name**

A line in the Claude Code transcript that begins with a mod's name can report that a change didn't load. A mod is a plugin whose functions Claude Code calls on events, and for one that Claude wrote, you adjust it by telling Claude what to change. When this line appears, ask Claude for a fix and paste the line into your message so that Claude sees it. Mods call for Claude Code v2.1.287 or later.